For a telecom's internal dashboard, a developer wants to color each of Claude's actions by who actually executes it. He has been guessing from tool names.

His organization is on Claude Enterprise and uses Inference hooks, so his AI security server already gets the answer in `tool_info.type` on each `tool_use` block of a tool call frame:

- `"platform"`: the Claude API runs the tool while serving the request.
- `"application"`: Anthropic runs it as part of the application that made the request.
- `"third_party"`: it is on a server Anthropic knows of, such as a connector or an MCP server. That doesn't mean Anthropic has vetted the server.
- `"client"`: any other tool, usually one that the calling application runs.

He should add a fifth color for unknowns, because new values might appear. For an unrecognized `type`, the server returns a verdict, not an error, and expects no other field with it.